Two services calling Claude Fable 5.2 through the Messages API might differ in style, one omitting the `thinking` field and the other always stating it. Caching treats them alike, and so does the model's behavior, provided the stated value is `{"type": "adaptive"}`. This applies to any Claude model that thinks by default. Models whose default is off, including Claude Opus 4.7 and Claude Sonnet 4.6, are outside the rule, because they think adaptively only when `"adaptive"` is sent.